Keeping the same organization ID and bringing some existing content along is the result of upgrading to the Claude Team plan in place. Not everything migrates, and whatever does move into the organization cannot be moved back to a personal account afterward. Users can tell that in-place is their default when the upgrade flow displays a checkbox labeled "Keep your personal account separate".